**Runner (Claude Code self-hosted environments)**

A runner is the long-lived process you deploy for a Claude Code self-hosted environment, a feature in public beta on Team and Enterprise plans. It registers with the environment, receives a runner token, and then polls for sessions. A session is one Claude Code task, started from claude.ai, the mobile app, or another Anthropic surface such as a scheduled task or an agent. For every session it takes on, the runner spawns a child Claude Code process, and the session runs in that child.